A customer-managed encryption key has to be usable for the Compliance API to return the local session content it protects. Once the key is disabled, revoked, destroyed or unreachable, `GET /v1/compliance/apps/sessions/local/{session_id}/messages` answers each page holding content that the key cannot decrypt with a 503:

```text
Captured content is temporarily unavailable. Try again shortly.
```

The words "temporarily" and "shortly" do not hold in this case. The error lasts exactly as long as the key remains unusable. Local sessions are the ones that run on users' machines.